A list cached from an earlier run is a risky basis for changing what Claude loads in Slack. Anything added to the Bundle in claude.ai since that read is absent from the stale copy and gets removed when it's sent. At the extreme, an empty list clears every plugin. For that reason, read the Claude Tag Bundle's plugins again right before calling the Bundle plugins update in the Claude Tag API, a beta available to Claude Enterprise organizations only.